The ruby-lsp plugin is a Ruby language server for Claude Code. According to its README, it provides code intelligence and analysis. The plugin lives in the `plugins/ruby-lsp` folder of claude-plugins-official, Anthropic's GitHub repository for its own Claude plugins. That repository's `/plugins` directory holds the internal plugins that Anthropic develops and maintains.